**A template for agents that coordinate several tools or steps**

When a Claude Code plugin agent has to run a multi-step process, manage resources, tools or dependencies, and see the work through to successful completion or integration, its system prompt can list those three duties as core responsibilities. The suggested first line is "You are an expert [domain] orchestrator specializing in coordinating [complex workflow]". That starting point comes from the plugin-dev plugin in anthropics/claude-plugins-official, whose agent-development skill includes `system-prompt-design.md` and labels the template Pattern 4, Orchestration Agents.